**Will `/claude-api hillclimb` start rewriting my app on its own?**

*I like the idea of automated improvement rounds on my Claude-powered app, but I'm nervous. Who decides what gets touched and how long it keeps going?*

You do. In the `/claude-api hillclimb` workflow, which improves an app iteratively against a fixed eval, three choices belong to the developer: what to change, how many rounds to run and when to stop. The workflow is meant to ask about these and not assume, and it offers a concrete default with each question so that a "yes" is often enough. It also needs your sign-off on a plan before the improvement loop begins. How often it checks in with you during the loop is one of the questions asked ahead of that sign-off.